**Prerequisites and neighboring commands**

A Claude Code slash command may depend on dependencies, permissions or environmental setup, for instance a Git repository, an existing branch and permission to read the repository. Such prerequisites are listed under REQUIREMENTS in the HTML comment that documents the command. Pointers to commands that are similar, commands that are complementary, and alternative approaches have their own heading, RELATED COMMANDS, with entries like `/another-command - Alternative approach`. The two headings are defined in `documentation-patterns.md`, a reference in the command-development skill of the plugin-dev plugin.